**`hooks/hooks.json` in a Claude Code mod**

`hooks/hooks.json` is the file in which a Claude Code mod names its entry point, the module that holds the mod's code. It does so with a `modules` array. In a mod called `gallery`, the file is `gallery/hooks/hooks.json`, and it points to the JavaScript saved beside it as `gallery/hooks/register.js`:

```json
{
  "modules": ["./register.js"]
}
```

The value is an array even though this example lists a single file.